Adding `with_response()` before `.await` changes what a call returns in the Anthropic Rust SDK (in beta). You receive a response value that exposes three parts of the Claude API's reply: `status()` for the status, `headers()` for the headers, and `into_body()` for the body. For a message call, `into_body().text()` then gives the text of the message.

```rust
let response = client.messages().create(params).with_response().await?;
println!("{} {:?}", response.status(), response.headers());
println!("{}", response.into_body().text());
```